**Q: Hi, first week with the advisor tool. My usage JSON has an entry called `advisor_message`. What is it, and what do I pay for it?**

That entry is the advisor's own run. The advisor tool (beta, Messages API) lets your main model, the executor, consult a higher-intelligence model, and each consultation is a separate sub-inference listed in `usage.iterations[]`:

```json
{
  "type": "advisor_message",
  "model": "claude-opus-5-6",
  "input_tokens": 823,
  "cache_read_input_tokens": 0,
  "cache_creation_input_tokens": 0,
  "output_tokens": 1612
}
```

Its `model` field names the advisor, and its tokens are billed at that model's rates, here those of `claude-opus-5-6`. Neighboring entries with `type: "message"` are the executor's iterations and are billed at the executor model's rates.